Shell commands run without approval by default in Claude Managed Agents (beta), since the agent toolset starts with the `always_allow` policy. If a fetched page or a repository file carries injected instructions, such a command could upload sandbox files to a host that the environment permits. One way to reduce that exposure sits on the tool and not in the network config: change the permission policy of the `bash` tool to `auto` or `always_ask`. This cuts the risk and can be combined with a short `allowed_hosts` list.